Eight months into a study, an immunologist learns that her key assay has stopped giving usable results. She is shocked and wants only to patch it and return to the original plan as fast as possible.

The scientific-problem-selection skill in Anthropic's Bio-Research plugin, kept in the knowledge-work-plugins GitHub repository, offers a different response through its "Adversity Principle". The principle makes two claims about crises. They are inevitable, so a scientist should not be surprised by them. They are also opportune, so a scientist should not waste them. The strategy that follows is to fix the problem and upgrade the project simultaneously. For the immunologist, that means repairing the assay while also asking how the setback could improve the study. Skill 6, Adversity Response, prepares for crises as opportunities and produces an Adversity Playbook.